**Q: My agent's job is to look up current release notes online. How do I give it web search without touching the other tools, and is that a sensible case for it?**

Yes, because the job as described needs the web. In Claude Managed Agents, the `agent_toolset_20260401` toolset switches individual tools through `configs` entries, each with a `name` and an `enabled` flag. In Python:

```python
{
    "type": "agent_toolset_20260401",
    "default_config": {"enabled": True, "permission_policy": {"type": "auto"}},
    "configs": [
        {"name": "web_fetch", "enabled": False},
        {"name": "web_search", "enabled": True},
    ],
}
```

Set `web_fetch` to `True` the same way if the task calls for it. The rule for both web tools is to enable them only when the stated job requires the web. A general-purpose or open-ended agent keeps them off.